**Our proxy decrypts and re-signs HTTPS traffic. Will Claude Desktop on our Macs choke on that, or do I need to import our certificate into the app somewhere?**

Usually no import into the app is needed. A TLS-intercepting proxy presents its own certificate authority (CA), and Claude Desktop on 3P (third-party inference) trusts the operating system's certificate store.

Sessions in the Claude and Code tabs are run by the agent, the Claude Code engine inside the app. On macOS, the app configures the agent to trust the System keychain in addition to its bundled CA roots. A corporate CA installed in the System keychain therefore normally works without extra setup. If the agent still fails certificate verification, Claude Desktop 4.16336.0 or later lets you give it a certificate file instead.